The head of engineering at an escape-room booking platform wants to keep a co-founder out of the workspace that runs puzzle-hint generation. A workspace is one division of a Claude Platform organization. The co-founder is an organization admin, and neither removing him nor lowering his workspace role is possible.

Claude Platform fixes the workspace access of organization admins and billing members for as long as they hold those roles. They cannot be removed from workspaces, and their workspace roles cannot be changed. The single exception is that a billing member can be upgraded to Workspace Admin.

Any other change starts at the organization level. The co-founder's organization role has to change first, for example to developer. That demotion removes his access to all workspaces except those where he was manually assigned a role, and he can be added manually to whichever others he still needs.